**Q: I assumed only our Primary Owner could view the Claude Enterprise security center. Is that right, or can a colleague in IT get in too?**

Access is wider than that. Owners can open the security center as well as the Primary Owner. Other users can also open it if their custom role includes Security posture access, which is granted through role-based access control (RBAC). Your IT colleague could therefore reach the page through a custom role that carries this access.

An exception applies: some organizations, including HIPAA-ready ones, can't give Security posture access through custom roles. The security center itself is the Organization settings page that compares your Claude settings with Anthropic's recommended configuration.